**Eight checks before a Zoom integration launches**

Eight checks stand between a Zoom integration in development and its launch, according to the partner-built Zoom plugin for Claude in Anthropic's knowledge-work-plugins repository. Three concern access and verification: running the OAuth flow end-to-end, confirming webhook signature validation, and confirming recording download permissions. Two concern coverage: multiple user types and every target platform for the SDK. The remaining three concern failure and load: graceful handling of rate limiting, error scenarios, and a load test at the expected user volume. The plugin's testing guide collects them under the heading "Before Going Live".